Retiring last quarter's formatting rules to an archive folder does not require resending their text. In a Claude Managed Agents memory store (public beta, text files that persist across sessions), host-side Python code passes the memory's ID, the store's ID and the new location, leaving `content` out:

```python
client.beta.memory_stores.memories.update(
    mem.id,
    memory_store_id=store.id,
    path="/archive/2026_q1_formatting.md",  # rename
)
```

Moves and renames are therefore a job for `memories.update`. The call succeeds only when nothing occupies the target path, and a taken destination produces a `409` with `memory_path_conflict_error`.